**Exposing the target of an MCP request in a header**

A client that calls a tool, reads a resource or fetches a prompt over MCP Streamable HTTP (Model Context Protocol revision 2026-07-28) has to state the target twice: once in the JSON-RPC body, as `params.name` or `params.uri`, and once in an HTTP header. For `tools/call`, `resources/read` and `prompts/get`, that required header is `Mcp-Name`.

```http
Mcp-Method: tools/call
Mcp-Name: execute_sql
```

Some names and URIs don't fit safely in a plain ASCII header, for example ones with non-ASCII characters. Those MUST be sent Base64-encoded between the prefix `=?base64?` and the suffix `?=`, a form called the Base64 sentinel format.